Adaptive thinking puts Claude in charge of its own reasoning. For every request sent through Claude Platform, the model settles whether any thinking is needed and, if so, how long it should last. The developer supplies no token budget. Mixed traffic is a good match for this: a difficult request receives the reasoning it requires, and a routine one is not slowed down.